**Q: I keep seeing "Matt Pocock's Skills" mentioned. What is it, and where do I find it?**

Matt Pocock's Skills is a plugin listed in the Claude marketplace, at claude.com/marketplace/plugins/mattpocock-skills. It bundles 21 agent skills, which its listing calls composable. The stated purpose of the collection is to "embed real software engineering discipline into your AI-assisted workflow." In practice, the skills cover ground such as test-driven development, code review, domain modeling, and spec and ticket generation. You use them through commands, for example `/tdd` for test-driven development or `/code-review` for reviewing code.